Every time someone logs in, a screenwriting-collaboration tool discards the old session and starts a new one. That causes a problem for writers who connect from Claude: after they return from approving the sign-in, the server no longer has the request that Claude sent.

This is a known failure in sign-up from your connector, the feature that offers **Continue with Claude** to people who add a connector. It is part of signing in with Claude, which is in beta. If a server resets the session at login, it has to carry Claude's request over to the new session. Otherwise the request is gone when the person returns.

The developer updates the login code so that the new session receives Claude's request from the old one. One other cause produces the same symptom: a `SameSite=Strict` session cookie, which should become `SameSite=Lax`.